Aisha is writing an admin form where her teammates set up credential stores for their Claude agents. She left the name box optional and put no length check on it, assuming the API would accept anything or nothing there.

That assumption does not hold for Create a Vault (`POST /v1/vaults`) in the Claude API's Managed Agents beta. A vault holds credentials that agents use during sessions, and creating one requires `display_name`, a human-readable string. The name must be at least 1 and at most 255 characters long, so an empty string is out of range, and so is a 300-character description. Aisha should mark the field as required in her form and cap it at 255 characters. A valid minimal body is:

```json
{
  "display_name": "Example vault"
}
```